A novelist's drafting companion holds one continuous conversation for an entire book. The app condensed the first ten chapters of discussion weeks ago, so the message list now opens with that summary. Ten chapters later the history is long once more, and the developer isn't sure a second round is possible.

It is possible with compaction on demand, in beta on the Claude API. In this feature the app requests a summary that Claude writes on the server and receives a block, called a compaction block, that goes first in `messages`. A conversation that already starts with a compaction block can be compacted again when it grows long again.

The developer decides the moment, as with the first round, by sending a request with the `compact-2026-09-04` beta header and the top-level `compaction` parameter. The returned block then takes the place of the messages it summarizes.